**I'm new to Claude Code plugins. I went to update one and it showed me a script path and a zip URL and asked me to accept. Will I see that every time?**

Yes, on each install or update of that single plugin from one of three places. The plugin's entry sets a `headersHelper`, a command that prints the HTTP headers used to download its archive. Claude Code shows you the command and the archive URL, and runs the command only after you accept, in these places:

- A terminal session, from the plugin's own view in `/plugin`
- Your shell, with `claude plugin install` or `claude plugin update`
- The VS Code extension's **Manage plugins** dialog, with extension version 2.1.290 or later

Some typed forms of `/plugin install` skip the prompt on Claude Code v2.1.339 or later.